Across a three-turn Claude API conversation, logs may show a thinking block in the first response, none in the second and a new one in the third. The first response contained a tool request. The second answered the `tool_result` with text only. The third followed a fresh `user` message outside the tool use cycle, which is the point where Claude thinks again. This pattern is the expected behavior of thinking with tool use whenever interleaved thinking, the ability to reason between tool calls, is not enabled.